The prompt in Claude Desktop (macOS 14 or later) that keeps a renamed or moved folder connected has exceptions tied to paths and destinations. It doesn't appear if you connected the folder through a symbolic link. It doesn't appear if you moved the folder into a protected folder or one your organization doesn't allow. Nor does it appear if the old or new location is very long or has symbols, emoji, or many spaces in it. Claude then can't reach the folder until you connect it from its new location.